`ga4-events-and-key-events` is a skill in Google Analytics Skills – Automations.app, a plugin available in the Claude marketplace. It audits four aspects of events in Google Analytics 4 (GA4): event counts, taxonomy, parameter availability and key-event trends. The skill is used to diagnose changes in counts or to draft measurement specifications, and it does so without changing settings.